`GET /users/{userId}/recordings` is the Zoom REST API endpoint that lists a user's cloud recordings, according to the recordings reference in the Zoom plugin of Anthropic's knowledge-work-plugins repository.

```bash
GET /users/{userId}/recordings
```

It accepts two query parameters: `from`, the start date, and `to`, the end date. Each date is written in YYYY-MM-DD format.